**My POST to `/v1/organizations/users/{user_id}/sign_out` comes back 400. I'm only sending auth and version headers. What's missing?**

The beta header is missing. The Claude API's Sign Out User endpoint is in beta, and every request must include this line:

```
anthropic-beta: admin-user-sign-out-2026-10-08
```

A request without it returns `400`. If you add the header and still get `400`, read `error.details.error_code` in the response body. The beta is for Claude Enterprise organizations, and `organization_not_enrolled_in_beta` means it isn't enabled for yours. The codes `cannot_sign_out_primary_owner` and `cannot_sign_out_self` also come with `400`, and they mean the target is the primary owner or the user your key or token belongs to.